A name is all that Terraform needs in order to declare a non-human identity in an Anthropic organization. With the public beta Anthropic Terraform provider, the smallest configuration supplies that one value and leaves every optional argument out:

```terraform
resource "anthropic_service_account" "example_service_account" {
  name = "ci-deploy-bot"
}
```

Here `ci-deploy-bot` is only the sample value used in the provider's documentation, and the resource type being configured is `anthropic_service_account`.